Twenty files is the upper limit for merging PDFs with the Claude marketplace plugin that connects to pdf.net. A user of the same plugin can also divide a PDF by choosing a page range, compress a PDF, or turn one into a Word, Excel or PowerPoint file, all from a chat with Claude. The plugin is listed under the name PDF.net.